**Q: We never chose a model for Claude Code on Google Cloud's Agent Platform, and I told finance we'd be paying Sonnet prices. Was I wrong?**

Yes. A deployment on Agent Platform (formerly Vertex AI) that doesn't pin a primary model is billed at the Opus rate, because the default primary model is `claude-opus-5-6`, and Opus models cost more per token than Sonnet models. To make Sonnet 5 the primary model, set `ANTHROPIC_MODEL` to its full model ID:

```bash
export ANTHROPIC_MODEL='claude-sonnet-5'
```

There is one related case. If a deployment sets `ANTHROPIC_DEFAULT_SONNET_MODEL` and leaves `ANTHROPIC_DEFAULT_OPUS_MODEL` unset, that Sonnet model stays the default, unless the `enforceAvailableModels` setting is on.